To let Claude know who wrote a pull request, a workflow can place the author's login in the prompt next to the repository name (`REPO`) and the pull request number (`PR NUMBER`):

```yaml
CONTRIBUTOR: ${{ github.event.pull_request.user.login }}
```

This line appears in the "Review PRs from External Contributors" example of the Claude Code Action solutions guide, which lists including the contributor username in context among its key configuration points. The same prompt repeats the login in the sentence `This is a first-time contribution from @${{ github.event.pull_request.user.login }}.` Unmodified, that example skips fork pull requests.